**We upgraded our self-hosted Claude Managed Agents deployment last week and now want to go back. Our agents reach MCP servers through workload authorization grants. What should I capture first?**

Save the API's record of each active `wag` credential before you roll back. A `wag` credential is the vault entry that gives an agent access to an MCP server through workload authorization grants (WAG, in beta), where your server obtains an OAuth access token for the agent.

Fetch those records with a caller that can read every vault, such as an `admin`, so that none are missed. For the complete rollback procedure, use the documentation in the archive of the release that you're leaving, which here is the one you upgraded to last week.